To get Claude Code starting again after a sign-in to an Enterprise Admin Console organization runs out, the developer signs in once more and picks the same organization. Someone working in VS Code looks in the chat tab for **Sign in again**, clicks it, and chooses the organization. If that option is missing, or if the developer works in the terminal anyway, they run `claude auth login` in a terminal and choose the organization there.